**Q: How do I see the numbers for the single-agent-loop-kit as-tool run? The write-up doesn't list them.**

The measured results were removed from the write-up, but the `compare.py` script in anthropics/single-agent-loop-kit prints them from the recorded results. Run these from `examples/support-desk`:

```bash
python3 ../../skill/scripts/compare.py example-run/as-tool/results baseline v1
python3 ../../skill/scripts/compare.py example-run/as-tool/results baseline-t01-t10 v1-t01-t10
```

The first command compares the two full runs: `baseline`, the system as it started, against `v1`, where the `diagnostics` subagent is called as a tool. The second passes `baseline-t01-t10` and `v1-t01-t10` as the variant names and compares the four extra reps of tasks t01 and t10 that were run on each side before the decision.